**Is there a verbose mode that reveals why `ant` was refused?**

*My command to connect a Google Cloud Storage bucket got turned down. I figure the CLI hides the details and I need some debug switch.*

You already have the details. When the Admin API refuses an Enterprise Frontier Safeguards (EFS) customer-owned storage request, the `ant` CLI prints the whole response body, so scroll back through the output of the command that failed.

The field to find is `error.details.error_code`. It's nested: open `error`, then `details`, and read `error_code`. That is the field to check on any refused request in this storage setup, whether it registers, checks, or attaches your bucket. EFS is in beta.